**My understanding is that Claude picks the list of evidence to gather and saves it without asking me. Is that how the employment-legal investigation skill works?**

No, the attorney sees it first. In Step 3 of opening a matter, the internal-investigation skill in Anthropic's claude-for-legal employment-legal plugin tells Claude to generate a sources checklist from the investigation type, present it, and ask: "Does this fit your matter? Let me know if any items are not applicable (I'll mark them N/A) or if there are additional sources specific to this situation."

After presenting the checklist, Claude writes it to the investigation folder:

```
~/.claude/plugins/config/claude-for-legal/employment-legal/investigation-[slug]/sources-checklist.yaml
```

The attorney can therefore have inapplicable items marked N/A and can name further sources particular to the matter.